`APIKey`, `UserID` and `GitLab` show how words are cased in new hand-written public names, parameters and options of the Anthropic SDK for Go. The first two put an initialism in capitals, which PascalCase and camelCase names must do except where the initialism opens a camelCase name. The third preserves the capitals of a product name that is not an initialism. Names that override or implement an existing one are exempt, as is the same option on another client. Reviewers mark any other miscased word as Important under the anthropic-sdk-go repository's `REVIEW.md`.